In her first week as a sales assistant, Amara gets a login to her employer's Claude Enterprise account. She is unsure which tasks the company wants her to bring to Claude and starts drafting a message to Anthropic to ask what the rules are.

That question should go to her own organization's administrators. Anyone using Claude for Work, meaning a Team or Enterprise plan, is advised to consult those administrators about Claude usage policies. The reason lies in how the roles are split: the customer organization keeps control over its Users' data, while Anthropic only processes that data on the customer's behalf, to provide the service and according to the agreement between them. Amara is a User, and her employer is the customer. Her next move is to find out who administers the company's Claude account and ask them for the usage policy.